**Which Claude models to enable for unpinned Claude Code**

Two models, not one, should be enabled in Model Garden (the model cards in the Google Cloud console) when Claude Code runs on the Google managed Claude service without a pinned model. Claude Code splits its work between them on Agent Platform. Background tasks go to its default Claude Sonnet model, while the primary model is `claude-opus-5-5`. Enabling only the primary one leaves out the model used for background tasks.